# How to split a long CLAUDE.md with imports in Claude Code

A project's CLAUDE.md, the guidance file Claude Code loads at launch, can turn into one wall of text. The path-to-file import syntax breaks it into pieces. An import is a line made of an `@` followed by a file path.

**Step 1: Prune first.** Handle the file as you would production code. Read each line, and delete any line whose presence you cannot justify.

**Step 2: Group what remains by topic.** Move each group into its own file, such as one for code style, one for testing and one for workflow.

**Step 3: Point to those files from CLAUDE.md.**

```
@.claude/conventions/code-style.md
@.claude/conventions/testing.md
@.claude/conventions/workflow.md
```

**Step 4: Keep editing.** The file is never finished, so expect to revise it again.

## What the split does and does not change

At launch, Claude expands each imported file inline, at the spot where it was referenced. The contents of `code-style.md`, `testing.md` and `workflow.md` all load up front, just as they did when they sat in a single file. Imports keep the material tidy, but the amount of context Claude has to read stays the same.

That limit is the reason pruning comes first. CLAUDE.md is guidance rather than enforced configuration, and all of its lines compete for Claude's attention. More text means that each rule is followed less reliably. Moving rules into imported files leaves the load as large as before, whereas deleting unneeded lines makes the file leaner, and Claude follows more of a lean file.